The startup script for a campground reservation system's coding agent tells it to run `git clone` by hand before doing anything else, which means handing the agent a token as plain text.

Claude Managed Agents replaces this with a `github_repository` resource, which clones the repository into the session container before the agent begins execution. In the Python SDK (beta namespace), the session is started like this:

```python
import os

session = client.beta.sessions.create(
    agent=agent.id,
    environment_id=env_id,
    vault_ids=[vault_id],
    resources=[{
        "type": "github_repository",
        "url": "https://github.com/owner/repo",
        "authorization_token": os.environ["GITHUB_TOKEN"],
        "checkout": {"type": "branch", "name": "main"},
    }],
)
```

`environment_id` names the reusable container template, and `vault_ids` points to the vault holding the GitHub MCP OAuth credential. The `authorization_token` is never placed inside the container; an Anthropic-side git proxy injects it. Repositories stay attached for the session's lifetime, so mounting a different one requires a new session.